A film crew's production assistant uses a small call-sheet server constantly and a sprawling equipment-rental server rarely. The developer wants to hold back only the rental tools, and the two services issue different credentials.

The MCP connector (beta, Messages API) handles both wishes, because settings live on each toolset, the `mcp_toolset` entry in `tools` that represents one remote Model Context Protocol server. One toolset can defer loading while the other stays plain:

```json
"tools": [
  {"type": "mcp_toolset", "mcp_server_name": "mcp-server-1"},
  {
    "type": "mcp_toolset",
    "mcp_server_name": "mcp-server-2",
    "default_config": {"defer_loading": true}
  }
]
```

Here `mcp-server-1` serves call sheets and `mcp-server-2` serves rentals. In `mcp_servers`, each definition carries its own `url`, `name` and `authorization_token`, so the credentials stay separate. `defer_loading` is intended for use with the Tool search tool, so that only tools relevant to a query are surfaced.